Scholar Sidekick, a Claude marketplace plugin for scholarly references, formats citations in 10,000+ CSL styles. CSL (Citation Style Language) styles define how a citation is laid out. The styles it names include Vancouver, APA, AMA, IEEE, Chicago, Harvard, MLA, Nature, BMJ and Lancet, with many more available. Formatting is the job of the plugin's `formatCitation` tool.